**Where do I control location access for the Claude mobile app? Same question for the browser extension.**

On the device itself. For non-web surfaces of Claude's consumer products (plans such as Free, Pro and Max), including the mobile app and the browser extension, Claude's access to location data is managed at the device level. The privacy dashboard is where you disable location use for enhancing product features like web search, but for those non-web surfaces you should look to your device's controls. Anthropic's separate country/region-level inference for security and anti-abuse is mandatory and has no off switch.